**Two of our services share one library of tool definitions, but they send different code execution versions. Do we need two copies of each tool?**

One copy is enough. For programmatic tool calling on the Claude API (Claude calling your tools from code it runs in a container), the `allowed_callers` field accepts both `"code_execution_20260120"` and `"code_execution_20260521"`, and the two are interchangeable. A request that declares either version of the code execution tool satisfies a tool that lists either caller, so a definition with `"allowed_callers": ["code_execution_20260120"]` works for both services.

Watch the response side. Response blocks always tag the caller as `code_execution_20260120`, whichever version the request declared:

```json
"caller": { "type": "code_execution_20260120", "tool_id": "srvtoolu_abc123" }
```

A check that waits for `code_execution_20260521` in `caller.type` will never match.